Checking that an example's plumbing works does not have to involve a live run, and in Anthropic's single agent loop kit anything that calls a real model spends money. The kit offers an offline way to run its example for such checks, with one caveat: the scores that come out are meaningless and cannot stand in for real results. To get this offline run, give `KIT_MODEL`, which supplies the kit's model, the value `fake`, written as `KIT_MODEL=fake`.